# Questions from industry teams about Claude's ClinicalTrials.gov connector

The ClinicalTrials.gov connector gives Claude tools for the ClinicalTrials.gov clinical trial registry. These answers cover its use inside a drug developer.

**How can we see what a competitor is developing?**
The tool for this is `search_by_sponsor`. Given a company or institution ("Pfizer", "NIH" and "Mayo Clinic" are examples), it finds all the trials that the organization funds and can narrow them by condition and phase. This supports pipeline analysis, competitive intelligence and drug development tracking. Try "What Phase 3 oncology trials is Pfizer currently running? Show their cancer pipeline".

**Can we compare what those trials measure?**
Yes, with `analyze_endpoints`. For one trial's NCT ID, the identifier of that study, single-trial analysis returns all of its endpoints (outcome measures). Aggregate analysis works across many trials in a therapeutic area and surfaces common endpoint patterns, which shows the standard measures and helps benchmark a protocol design.

**What must sponsors put in the registry, and when?**
Interventional trials of FDA-regulated products all have to be registered ahead of enrollment, per FDAAA 801. The deadline for submitting results is one year after study completion.

**Which departments use the connector, and for what?**
- Regulatory affairs professionals verify trial registration compliance and identify precedent trials.
- Protocol writers and clinical operations teams benchmark endpoints, design eligibility criteria and estimate enrollment timelines.
- Medical affairs teams and health economists find gaps in the evidence and support payer value dossiers.
- Pharmaceutical and biotech companies analyze competitor pipelines and benchmark their study designs.